**Keeping skills with the agent or with the code**

Where should an agent's reusable expertise come from? Claude Managed Agents (beta) offers two answers, one tied to the session and one tied to the agent. If the skills sit in a codebase, mount that GitHub repository on the session with the `github_repository` resource; its root `.claude/skills` directory is scanned at session start. If the skills should be part of the agent's definition, attach them through the agent's `skills` array, with entries such as `{ type: "anthropic", skill_id: "xlsx" }` in the TypeScript SDK.